csharp-ls, the language server used by Anthropic's csharp-lsp plugin for Claude Code, can be installed on macOS through Homebrew:

```bash
brew install csharp-ls
```

The plugin's README presents this as the second of two installation methods and marks it for macOS. The first method, installing csharp-ls as a global .NET tool with `dotnet tool install --global csharp-ls`, is the one that the README labels as recommended.